**I remember Claude Code hanging forever when AWS credentials got stuck. Is that still how it behaves?**

Not anymore. That was the behavior before v2.1.207, when a stalled AWS credential chain left the request waiting indefinitely. From v2.1.207, Claude Code fails the request instead, and the limit for the AWS default credential provider chain is 60 seconds.

The wording has also changed. Before v2.1.267, the timeout message read `API Error: AWS default-chain credential resolve timed out`. From v2.1.267, that text appears as the detail in a longer message:

```text
API Error: Could not load AWS credentials · AWS default-chain credential resolve timed out. Check or refresh your AWS credentials and try again.
```